**Organization settings in a Claude for Teachers school or district organization**

Organization settings holds all the admin controls for a Claude for Teachers organization that a US K-12 school or district has set up. That organization is a free Claude Enterprise organization, so its controls are the standard Enterprise set. From there, an admin manages members and roles, requires district single sign-on (SSO), provisions members through SCIM, verifies domains, picks connectors, sets a default model and organization-wide instructions, and tracks usage. The organization is for educators, and student accounts aren't part of the offering.